**Where does batch creation live on the PHP client?**

*Claude API, PHP SDK. I've got 300 product descriptions to summarize and want to send them as one job. Which object, which method?*

That job is a message batch, and the Claude PHP SDK exposes the Message Batches API at `$client->messages->batches`. Call `create()` on it and pass your entries through the named argument `requests:`, which takes an array with one entry per request:

```php
$batch = $client->messages->batches->create(requests: [
    ['customID' => 'product-1', 'params' => ['model' => 'claude-opus-5-6', 'maxTokens' => 1024, 'messages' => $messagesA]],
    ['customID' => 'product-2', 'params' => ['model' => 'claude-opus-5-6', 'maxTokens' => 1024, 'messages' => $messagesB]],
]);
```

Here `$messagesA` and `$messagesB` are your own message arrays. Hold on to `$batch->id`, because both the status check and the results call need it.